# Code review: a script that answers mcpdo elicitations

The script under review uses `mcpdo`, the experimental MCP client from `@modelcontextprotocol/inspector`. The server it calls sometimes asks a question mid-call, known as an elicitation. `$ID` holds the `elicitationId` that the call returned.

```bash
mcpdo connect my-server
mcpdo @my-server tools/call echo message:=hi --format json
mcpdo elicitation/respond "$ID" --decline
```

**Comment 1: terminal testing hides the scripted path.** The author tried the tool call by hand without `--format json`. On an interactive TTY, `mcpdo` handles a legacy `elicitation/create`, a modern MRTR round or a task in `input_required` by prompting inline: field-by-field prompts plus a review step for forms, or a printed URL and a wait for confirmation in URL mode. The script gets none of these prompts, because `--format json` parks the call instead.

**Comment 2: `--decline` does not cover both modes.** It works for form mode only. The connection advertises both modes, since `--elicit both` is the default, so a URL-mode question can arrive. `--cancel` is the reply that fits either mode. A form is answered with fields such as `approved:=true` or with JSON, and `--done` tells a URL-mode elicitation that the user finished. Nothing accepts URL mode automatically.

**Comment 3: the script refuses every question, so turn them off.** Connecting with `--elicit off` keeps the server from asking at all, which removes the response line:

```bash
mcpdo connect my-server --elicit off
mcpdo @my-server tools/call echo message:=hi --format json
```

If forms should still get through, `--elicit form` advertises only that mode, and `--elicit url` does the same for URL mode.